Any GitHub Actions run can request a signed identity token, so something has to determine which runs may turn that token into Claude API access. With Workload Identity Federation, the decision rests on the claims inside the token: `sub`, holding the repository and trigger, along with others like `ref` and `repository_owner`. The object on the Anthropic side that is matched against those claims is called a federation rule.